**Q: I'm writing error handling for the call that toggles the Compliance API. Which failures should I branch on?**

The Claude API's beta Update Compliance Settings endpoint, `POST /v1/organizations/compliance_settings`, has two specific error codes. Each appears as the value of `error.details.error_code` in the response body:

- `compliance_api_in_use` comes with HTTP status 400.
- `sandbox_egress_restricted` comes with HTTP status 403.

The first can be returned when a `disabled` request would turn the Compliance API off while the organization has a feature that requires it, and the message identifies that feature. These two codes aren't the only possible failures. Like any method in the API, this one can also return the general HTTP errors, so keep a fallback branch for them.